Gareth manages Windows PCs at an accounting office. He put Claude's proxy address in a user's part of the registry, restarted the app, and saw no change. The office's other Claude policies are set for the whole machine.

To pin a proxy for Claude Desktop on 3P on Windows, an administrator adds a `REG_SZ` value named `egressProxyUrl`, holding an address such as `http://proxy.example.com:8080`. It belongs under one of two keys:

- `HKLM\SOFTWARE\Policies\Claude` for machine policy.
- `HKCU\SOFTWARE\Policies\Claude` if the rest of the registry policy is there.

The app ignores `HKCU` policy when machine policy is present, which explains Gareth's result. He should move the value to `HKLM\SOFTWARE\Policies\Claude`, then quit and reopen Claude Desktop. The value only has an effect in version 1.44121.1 or later.